**Switching Claude models per summarization task**

Different summarization tasks may call for different Claude models, and a model name fixed inside the API call has to be edited for each change. The Claude Cookbook's August 2024 summarization guide moves the choice into the function signature and forwards it to the Messages API in Python, where `prompt` holds the sublease instructions and text:

```python
response = client.messages.create(
    model=model,
    max_tokens=max_tokens,
    system="You are a legal analyst specializing in real estate law, known for highly accurate and detailed summaries of sublease agreements.",
    messages=[{"role": "user", "content": prompt}],
    stop_sequences=["</summary>"],
)
```

The function built this way is `guided_sublease_summary(text, model="claude-sonnet-5-5", max_tokens=8192)`.